**Q: We have OpenTelemetry registered globally in our Java app. I want one of our Anthropic clients to stay out of tracing. Do I have to tear down the global setup for that?**

No, the Anthropic Java SDK has a switch on the client builder. Pass `false` to `.openTelemetry(...)` when building the client that shouldn't be traced:

```java
var quietClient = AnthropicOkHttpClient.builder().fromEnv().openTelemetry(false).build();
```

That turns OpenTelemetry tracing off for `quietClient`. Because the setting belongs to that one client, you can build it alongside another client that is traced and use `quietClient` for the Claude API calls you want left out. The same method name also accepts an `OpenTelemetryOptions` object when you want to customize tracing instead of disabling it.